Sensitivity label blocking, in beta for Claude Enterprise plans, has the Microsoft 365 connector check labels on a specific set of file types: Word, Excel, and PowerPoint files, PDFs, and MP4 videos. OneNote, Loop, and Whiteboard items are handled another way. As long as the organization's list holds at least one Microsoft Purview label, the connector refuses those items regardless of their label.